Claude Sonnet pricing comes in two levels, given here as base input / output in USD per million tokens (MTok). Claude Sonnet 5.6, Claude Sonnet 5.5 and Claude Sonnet 5 cost $2 / $10. Claude Sonnet 4.6 costs $3 / $15, as do the retired Claude Sonnet 4.5 and Claude Sonnet 4. For Claude Sonnet 5, the $2 / $10 rate was announced at launch as introductory pricing through August 31, 2026. It is now the standard price, and the rise to $3 / $15 scheduled for September 1, 2026 will not occur.